`ListComplianceActivities` is the IAM action that a calling principal needs in order to read the Compliance API's Activity Feed in a Claude Platform on AWS organization. Requests use AWS credentials. After enabling the Compliance API, such an organization creates no Compliance Access Key and no Admin API key for it.